On Monday, a café owner means to check whether the account can cover wages. The week fills up, and by Thursday night he only wants the pay run entered. The check he planned and the run he needs have drifted apart.

Anthropic's plan-payroll skill, part of the Small Business plugin, is built around this pattern. It treats "Can I make payroll" and "run payroll" as one worry rather than two separate questions. Its stated reasoning is that splitting them across two sessions "is how a run gets keyed in at 11pm without anyone checking the bank balance first."

The skill therefore handles both in a single chain. It forecasts cash with cash-flow-snapshot, drafts collection reminders with invoice-chase if there is a gap, and then prepares the run with payroll-prep. The café owner sees the cash verdict before the run is ready to submit.